**Family by family: which Claude models support keep-tail compaction**

Keep-tail compaction is a beta use of the Messages API in which older turns are condensed into a summary and recent turns follow it unchanged. The Claude API supports it on 18 models, more than any other platform. Those models fall into five families, and the families reach other platforms unevenly.

*Fable.* The Claude API covers Claude Fable 5.2, 5.1 and 5.

*Mythos.* The Claude API covers Claude Mythos 5.2, 5.1, 5 and Mythos Preview. Elsewhere the set varies. Google Cloud (Google managed) and Microsoft Foundry (hosted on Anthropic) carry 5.2, 5.1 and 5. Amazon Bedrock (bedrock-runtime) carries 5.2 and 5.1, while plain Amazon Bedrock carries 5.1 and 5. Neither Claude Platform on AWS nor Microsoft Foundry (hosted on Azure) has a Mythos entry.

*Opus.* Six versions are on the Claude API: 5.6, 5.5, 5, 4.8, 4.7 and 4.6.

*Sonnet.* Four versions are there: 5.6, 5.5, 5 and 4.6.

*Haiku.* Claude Haiku 5.5 is the single entry.

Outside the Mythos family, Claude Platform on AWS mirrors the Claude API exactly. All three Fable models, all six Opus models, all four Sonnet models and Haiku 5.5 support the feature there, 14 models in total.

Four models from three families share one footprint. Fable 5.2, Opus 5.6, Opus 4.6 and Sonnet 4.6 appear on the Claude API, bedrock-runtime, Claude Platform on AWS, Google Cloud (Google managed) and Foundry hosted on Anthropic. A developer on plain Amazon Bedrock or on Foundry hosted on Azure will find none of the four listed for keep-tail compaction.